"My summary chat isn't in the project, so it's safe," says a product manager at a garden supplies retailer. She owns a Claude Enterprise project in the new projects experience and opened that chat from one of her Cowork sessions. A developer is about to remove the project with the Compliance API.

Where the chat sits gives no protection, because the chats that Delete project can affect may be in any project or none. If the project's owner opened a chat from a Cowork session that the delete removes, the chat can stop taking messages. Such a chat should not be relied on to remain after the call, and the delete response will not name it.

The developer should export it first: call List chats with her ID in `user_ids[]` and no `project_ids[]`, then fetch the content with Get chat messages, using the `read:compliance_user_data` scope.